Moving a claude.ai chat into a project, or taking it out of one, sends it back through the next run of an incremental Compliance API export that uses `order_by=updated_at`. A new message or a deletion in claude.ai has the same effect, whereas a rename and other edits may not. Each run for a Claude Enterprise organization therefore mixes brand-new chats with older, changed ones. An export that blindly appends rows would store duplicates, so it should process results idempotently, matching on each chat's `id`.